Reading every seam from the producer's side and the consumer's side in the same pass, and running the checks the project has recorded, is the job of a read-only role agent in Thinh Le's Harness Loop plugin. It is called on after review and for each slice as it lands. Owning the fifth stage of the loop, this agent is the `verifier`.